**How long an agent's working files stay on a Docker host**

Shutting down a Docker Compose deployment of self-hosted Claude Managed Agents doesn't clean up after its sessions, because a stopped stack removes no volumes. The files from each session remain until the stack removes the volume that holds them. During that time, anyone in the host's `docker` group can read them, including any clone of a private repository. The files in question are the contents of the session's `/workspace`.